Response grading in the Anthropic Console lets subject matter experts rate the quality of responses on a 5-point scale. Developers can use those grades to see whether the changes they made to a prompt have improved response quality. Anthropic described the capability in its July 9, 2024 announcement of prompt evaluation in the Console, alongside side-by-side comparison of prompt outputs.